Halfway through renaming a component across a web project, Adaeze is tired of arrowing down to the same choice each time Claude Code asks permission for a file change. She would like one keystroke that picks "allow this for the rest of the session."

Shift+Tab does that. It is the default key for `confirm:cycleMode`, an action in the `Confirmation` keybinding context, which covers permission and confirmation dialogs. What it does on a file permission prompt depends on the prompt's state. If a comment field is open, Shift+Tab closes that field. If no field is open, it selects the option that allows the action for the rest of the session, but only when the permission prompt offers that option.

She can assign a different key to `confirm:cycleMode` in `~/.claude/keybindings.json`, inside a block with `"context": "Confirmation"`.